**Short-answer exam with key: exceptions in Claude's parallel tool use**

Parallel tool use lets Claude put several `tool_use` blocks (tool calls) in one response, and the application replies with a `tool_result` block for each.

**1. Name the tools whose batches a developer may not run concurrently.**
*Key:* The computer use tool and the browser use tool. Their batches run sequentially and stop at the first failure, and the calls left unrun are answered with `is_error: true`. For other tools, execution order is the developer's decision.

**2. Results for one assistant turn go in a single user message. How does this apply to async tools, the optional feature for slow custom tools?**
*Key:* It covers each call's first `tool_result` block. Further blocks from a call that is still running travel in later messages.

**3. State the parallel tool use setting and release status for Managed Agents.**
*Key:* Always on. It is in beta, for all models, on the Claude API, Claude Platform on AWS and Claude Models on Google Cloud (Anthropic managed).

**4. A team on Microsoft Foundry asks which API is listed for parallel tool use. What is the answer, and which platforms share it?**
*Key:* The Messages API alone; Managed Agents is not listed. Amazon Bedrock, Amazon Bedrock (bedrock-runtime) and Claude Models on Google Cloud (Google managed) share that answer.

**5. List the jobs that the SDK's tool runner handles automatically.**
*Key:* The agentic loop (the cycle of tool calls and results), error wrapping and type safety.